In the Claude Cookbook notebook "SubQuestionQueryEngine" (March 1, 2024), LlamaIndex's `SubQuestionQueryEngine` logs one more `POST https://api.anthropic.com/v1/messages` request after the last sub-answer and before the final response is displayed. The engine splits a multi-document query into sub-questions, and the Python notebook configures Claude Opus 5.5 as its LLM. For "Compare the investments made by Uber and Lyft", which produced four sub-questions, the log shows six Claude Messages API requests:

- one before the sub-questions are generated
- four for the sub-answers
- one at the end